`response.usage` is where the Claude API Python SDK shows whether prompt caching worked. Its `cache_read_input_tokens` field counts cache hits, priced at a reduced rate that differs by model. `cache_creation_input_tokens` counts tokens written to the cache, at about 1.25x cost, and `input_tokens` counts uncached tokens at full cost.

```python
print(response.usage.cache_read_input_tokens)      # served from cache
print(response.usage.cache_creation_input_tokens)  # written to cache
print(response.usage.input_tokens)                 # uncached
```